A running call, in the context of threshold compaction on the Claude API (beta header `compact-2026-01-12`), is an async tool call that had not finished when the API wrote its `compaction` block, the block that holds the summary of older context. Async calls may be answered by several `tool_result` blocks. Only one of them decides the matter: the newest result positioned before the `compaction` block. If that result carries `status: "running"`, the call counts as running at the block.